**Optional, default or mandatory plugins in Claude Desktop on 3P**

To have a marketplace's plugins come back at each sync, an administrator of Claude Desktop on 3P (third-party deployments) chooses `required`. To preinstall current and future plugins while letting a removal stick, the value is `auto_install`, shown as "Added by default". Leaving the choice to users is `available`, which applies by default, and deciding plugin by plugin in the `plugins` map is `by_plugin`. The two automatic modes need a pinned source when the host is public. These values go in the `installationPreference` field of an `allowedPluginMarketplaces` entry.

```json
{
  "source": "git",
  "url": "https://git.example.com/plugins.git",
  "ref": "<full commit SHA>",
  "installationPreference": "required"
}
```